**What comes in the "[Retiring] Intuit QuickBooks" plugin for Claude?**

Six skills, each covering one kind of task. The Claude marketplace lists them as `analyze-payroll-cost`, `business-health-check`, `chase-overdue-invoices`, `email-to-estimate-invoice`, `industry-benchmark` and `lending`. In that order, they analyze QuickBooks Payroll cost, produce a business health briefing from multiple reports, send payment reminders for invoices, turn a customer email thread into an estimate or invoice, compare your connected company with industry peers, and cover QuickBooks Capital small-business financing. The connector is retiring: it leaves the directory on Dec 22, 2026 and stops working in January 2027.